**The tools-list entry that stands for an MCP server**

With the beta MCP connector, a Claude API request refers to an MCP server's tools through a toolset entry in its tools list, keyed by the server's name. That entry can also hold a default setting and settings for individual tools, in `DefaultConfig` and `Configs`. Go expresses it as the `OfMCPToolset` member of `anthropic.BetaToolUnionParam`, pointing at a `BetaMCPToolsetParam`:

```go
{OfMCPToolset: &anthropic.BetaMCPToolsetParam{MCPServerName: "my-server"}},
```

A server named `my-server` has to be declared in `MCPServers` on the same `client.Beta.Messages.New` call.